A person who works with VoiceOver, NVDA, or another screen reader needs terminal output that can be read from top to bottom. Claude Code can print labeled lines of plain text in sequence instead of drawing boxes, animating progress, or redrawing content in place. Conversations, tool permission approvals, and end-to-end review of output all work in this linear form. The feature that provides it is called screen reader mode, and a user has to opt in to get it.